**Q: My impression is that most teams only start tuning performance once something has already gone wrong. Does Anthropic see it that way too?**

Yes. Anthropic's October 2025 article "Optimize code performance quickly" says performance optimization typically starts when users complain or when monitoring alerts fire. At that point developers reach for profiling tools, which identify where an application spends its time. The article names Chrome DevTools, New Relic and Datadog as examples. With those tools, developers examine flame graphs (visualizations of where execution time goes), identify CPU hotspots, and correlate the slow functions with business logic. The article presents this sequence as the usual reactive pattern and contrasts it with proactive optimization using Claude.ai and Claude Code.